**Connecting a custom MCP server for use in Slack**

An organization that runs its own MCP server, or relies on a tool missing from the offered choices, can still make it reachable for Claude in Slack channels. Claude Tag allows access to services that aren't shown in its **Add a connector** list. This is distinct from MCP servers a user has set up in a personal claude.ai or Claude Desktop account, which are not part of any channel's configuration.